**Q: Big log file, too large for Claude's normal file read. Any override in the TypeScript Agent SDK?**

Yes: the optional boolean `allow_large` on the `Read` tool's input type, `FileReadInput`. It lets Claude read a text file beyond the usual size limits, on the condition that the session's context window has room for it. It applies to text files and doesn't lift the context window constraint.

```json
{
  "file_path": "/var/log/app/server.log",
  "allow_large": true
}
```

Check your version first. The field requires Agent SDK v0.3.296 or later, the release that bundles Claude Code v2.1.296.